# Worked example: running a review cycle every half with Claude Cowork

Priya administers performance reviews twice a year. Her framework, rating definitions, template and manager instructions are in a folder on her laptop called `People/perf-cycle`.

**Setting up for repetition.** Since the work returns each half, she creates a project in Claude Cowork from that folder. The framework, instructions and memory stay attached to it.

**Authoring once.** She asks Claude to build a skill named `/manager-review`. A skill is a reusable process, so she writes it a single time and each manager inherits identical steps. Her request lists gathering input, scoring and drafting in that sequence, which makes the skill follow the process her managers were trained on.

**Adjusting and distributing.** The first version fills in her template differently than she wants. She explains the change to Claude, saves the updated skill and shares it with her teammates. All people managers now work from one framework, one set of rating language and one template.

**Automating the kickoff.** Priya could open Scheduled in the sidebar, but she asks Claude directly:

```text
Set up a scheduled task for every Monday at 9am: if new cycle files are in People/perf-cycle, refresh /manager-review from those files and draft the kickoff note with instructions for managers.
```

The resulting task, "Perf cycle kickoff", runs every Monday at 9:00am. When new cycle files are in the folder, Claude drafts an update to `/manager-review` from the latest framework, plus a kickoff note asking every manager to run the skill.

**The condition she has to meet.** The folder is on her own computer, so at that hour the laptop must be on and awake with the Claude desktop app open for Claude to access it.